**Q: Don't all the agents in a Claude Managed Agents coordinator session share one big context and tool pool?**

They don't. In a coordinator session (Managed Agents beta), each subagent runs in its own context with only its own tools, and it hands its result back to the coordinator via `send_to_parent`.

The Claude Cookbook's sales-proposal example shows why that helps. Its case-study picker reads seven files, and would read hundreds in production, but that volume stays in the picker's context rather than the coordinator's. Each specialist's system prompt sets the shape of its report. The picker's prompt ends with:

```
Return via send_to_parent: {"picks": [{"file": ..., "customer": ..., "why_relevant": ...}, ...]}
```

Because the researcher, picker and pricing modeler work separately, their three reports look quite different from one another.